**`hooks/.ccr-launcher/`**

`hooks/.ccr-launcher/` is a reserved subdirectory of a session's config directory in Claude Code self-hosted environments (public beta, Team and Enterprise plans). On v2.1.229 or later, the runner writes each hook script supplied by Anthropic's control plane there and registers the scripts in a separate settings file passed to the session with `--settings`. The seeded `settings.json` and your own scripts at `hooks/<name>` stay untouched. The runner recreates the subdirectory for each session and doesn't seed host content from `~/.claude/hooks/.ccr-launcher/`.